**Help text in Claude Code slash commands**

A Claude Code slash command is a Markdown file with optional YAML frontmatter, and its positional arguments are written `$1`, `$2` and so on. The command-development skill of the plugin-dev plugin, in Anthropic's claude-plugins-official GitHub repository, includes a reference called documentation-patterns.md. It describes two ways for a command to explain itself: help that the user asks for, and help that depends on context.

For complex commands the reference recommends a built-in help subcommand. The template declares `argument-hint: [subcommand] [args]` in its frontmatter and accepts three spellings of the request:

```markdown
if [ "$1" = "help" ] || [ "$1" = "--help" ] || [ "$1" = "-h" ]; then
  **Command Help**

  USAGE:
    /command [subcommand] [args]

  SUBCOMMANDS:
    init [name]       Initialize new configuration
    deploy [env]      Deploy to environment
    status            Show current status
    rollback          Rollback last deployment
    help              Show this help
```

Each subcommand is listed with its argument, where it has one, and a one-line description. An EXAMPLES block follows, with invocations such as `/command deploy staging`, and then a pointer to `/command [subcommand] --help` for detailed help on one subcommand. The help branch exits before regular command processing begins.

Contextual help covers the user who ran the command without naming an operation. That template tests `if [ -z "$1" ]` and reports "No operation specified". It then lists the available operations (analyze, fix and report in the template) with short descriptions, shows the usage line `/command [operation] [target]` with examples, and says "Run /command help for more details." before exiting. The command continues only if an operation was provided.